**Reviewing a skill before sharing it (Claude Desktop, Claude for Government)**

The pre-sharing review is a full read of a skill by its creator in Claude Desktop connected to Claude for Government. Open Plugins, then Skills, open the skill, and go through its description and all of its instructions. Three checks apply: the steps match how the team works, the skill holds no passwords or private details, and the agency's policies allow sharing it.